**Q: I keep reading about MCP and would love to just try it with Claude today. What's the easiest first step, and what do I click?**

Start by browsing for a Claude Connector that you can use immediately. That is Anthropic's recommendation, in its October 31, 2025 article, for anyone who wants to try the Model Context Protocol (MCP), the open standard for connecting LLMs to external systems.

Connectors are pre-built integrations that give Claude instant access to tools, databases and applications. Adding one takes three steps:

1. Open Claude.
2. Browse the available connectors.
3. Click to add the one you want.

Examples include Notion for workspace documentation and Linear for issue tracking.